# How to go from adding FXMacroData to a first research question

FXMacroData is a plugin in the Claude marketplace. By its listing's account, it offers official economic data, release calendars and actual release times, along with source-linked charts, release replays and FX (foreign exchange) backtests. One possible order for getting started has four steps.

**1. Add the plugin.** The FXMacroData listing has an "Add to Claude" link, which opens in a new tab.

**2. Note the connector.** The plugin includes a connector called Fxmacrodata. The address that it connects to is:

```
mcp.fxmacrodata.com
```

**3. Check the connection.** The plugin has a slash command for this purpose:

```
/connection-check
```

The command checks the hosted FXMacroData connection, and it also checks the no-key USD catalogue.

**4. Bring a research question.** For a macro question, the plugin offers this command:

```
/macro-research
```

Its listed job is to "Route a macro research question through available FXMacroData tools with provenance". Two conditions are built into that description. The question goes through the FXMacroData tools that are available, and the routing is done with provenance, which is the record of where information came from.

The commands in steps 3 and 4 have separate roles. `/connection-check` concerns the hosted connection and the catalogue, while `/macro-research` handles the question itself.